**Getting started when you want to run Managed Agents on your own server**

A developer who wants the self-hosted form of Claude Managed Agents has one of two paths, depending on whether one of their Claude Console organizations already has access. If one does, the path is to sign in at https://platform.claude.com and switch to that organization. If none does, the contact for requesting access is the developer's Anthropic account team.